**Briefing: Tseha's Tools and Access Model**

*Subject.* Tseha (Tseha.io) is a Claude marketplace listing that delivers an organization's development standards and design system information to Claude.

*Access.* Tseha is read-only, and it is scoped per project. Setup, as its listing describes it, consists of connecting Tseha and signing in. The listing says that Claude then automatically pulls the organization's standards, components and tokens whenever it helps with design or front-end work, and that this keeps AI-generated code consistent with the organization's system.

*Tools.* Tseha exposes nine tools, which fall into three groups by the verb that starts each name. Five begin with "get", three with "list" and one with "search":

- `get_component`
- `get_component_updates`
- `get_standards`
- `get_style`
- `get_style_tokens`
- `list_components`
- `list_packages`
- `list_projects`
- `search_components`

All three verbs describe retrieval, which is consistent with Tseha being read-only. Four of the nine names refer to components: `get_component`, `get_component_updates`, `list_components` and `search_components`.

*Version changes.* Besides describing a design system as it stands, Tseha provides what its listing calls component updates. These have two parts. One is the breaking changes between package versions, meaning changes that can stop existing code from working. The other is migration guidance for moving from one package version to another.